When Claude Models on Google Cloud (Anthropic managed) quits working in a project after someone changed IAM grants, one possible cause is the removal of grants that the product depends on. Those grants belong to an identity that was set up for the project at the time the API service was turned on, and they must be left alone. The identity is the service agent created by enabling `claude.googleapis.com`.